**Q: I'm new to Zoom's mail endpoints. What can I actually do with email filters through the Zoom Mail API?**

The Zoom Mail API reference in the Zoom plugin's rest-api skill (in the GitHub repository anthropics/knowledge-work-plugins) lists four operations under its Settings.Filters tag. You can list a mailbox's email filters, create a filter, get one filter, and delete one filter. All four sit under `/emails/mailboxes/{email}/settings/filters`, relative to the base URL `https://api.zoom.us/v2`.

No update operation for filters appears in that inventory. The reference describes itself as a mirror of the official Zoom API Hub OpenAPI document for Mail, and it advises checking the API Hub operation page for exact scopes before implementation, since scopes are defined per operation.